"The catalog is there, so why don't I have the formatter?" asks Dana, a data analyst who just opened her team's repository in Claude Code and trusted the folder. The project's `.claude/settings.json` contains this:

```json
{
  "extraKnownMarketplaces": {
    "team-tools": {
      "source": {
        "source": "github",
        "repo": "acme-corp/claude-plugins"
      }
    }
  },
  "enabledPlugins": {
    "code-formatter@team-tools": true
  }
}
```

Registering and installing are separate matters. `extraKnownMarketplaces` makes Claude Code know a plugin marketplace. `enabledPlugins` turns individual plugins on or off, keyed by `plugin-name@marketplace-name`. Whether a plugin that `enabledPlugins` names from a registered marketplace installs depends on two things: where that plugin itself comes from, and which settings file enables it.

In Dana's case the enabling file is project settings. Those turn plugins on for everyone in the repository without installing them, so each user, Dana included, installs the plugin.